After `/regulatory-legal:gaps` or `/regulatory-legal:policy-diff` has found a gap between a regulation and an internal policy, someone still has to draft wording that closes it. In Anthropic's anthropics/claude-for-legal repository on GitHub, the Regulatory Counsel plugin (regulatory-legal) handles that drafting with a proposed markup intended only as a first draft for internal reviewers, never as text to drop straight into approved policy documents. The skill that writes this markup is `/policy-redraft`.